Which thinking blocks must go after a Claude API 400 `Invalid signature in thinking block`? Normally, the block that the error names and each thinking block following it. With `role: "system"` messages or two same-role messages in a row, all of them. Text and tool calls remain, and this is done once. The error affects Claude Opus 5.6, Sonnet 5.6, Fable 5.2 and Mythos 5.2 on all accounts, plus Opus 5.5, Sonnet 5.5, Haiku 5.5, Fable 5.1 and Mythos 5.1 under preserved thinking. With thinking on (not Sonnet 5.5's `between_tools`), another option is `prefix_mismatch_behavior: "drop_block"`.